# Worked example: resetting idle time before an unpause (Python SDK)

An administrator of a self-hosted Claude Managed Agents server on Docker Compose paused an agent and spent more than a week investigating its behavior. The idle limit for `/workspace` volumes, the storage for session files, is still the default of 7 days. `CMA_SANDBOX_WORKSPACE_KEEP` in `.env` is the setting that controls it.

Unpausing right away is risky. Idle time can continue to count through a pause, and the next check after the unpause, which comes hourly or at a restart, can delete any volume past the limit.

The fix is an update session request that changes nothing, sent to each session that is idle or `paused`. The administrator confirms that the agent's status is `paused`, then runs this script from a terminal that points at the self-hosted server:

```python
client = Anthropic()

for session in client.beta.sessions.list(
    agent_id="agent_local_011CYm1BLqPXpQRk5khsSXrs", statuses=["idle"]
):
    print(session.id, client.beta.sessions.update(session.id).updated_at)
```

The loop lists the agent's sessions with the `idle` status. For each one, it calls `update` with only the session ID and prints the ID next to the returned `updated_at` value. The methods sit under `client.beta.sessions`.

The script runs just before the unpause. The SDK has no method for pausing or unpausing an agent, so the administrator follows it with an HTTP `POST` to `/v1/agents/agent_local_011CYm1BLqPXpQRk5khsSXrs/unpause` on the same server.